# Shared settings in a Claude Enterprise MCP tunnel: add without taking away

Routes in a Claude Enterprise MCP tunnel, each of which maps a name to an internal MCP server, have no proxy settings of their own. They all use one configuration, kept under `gateway.config` in Helm chart values or in `config/mcp-proxy.yaml` on Docker Compose. An edit for the newest server therefore applies to every older server as well. Extend the `upstream` key if it exists, and treat each dot in a name such as `upstream.tls.ca_file` as a nested key. Three values deserve particular care.

**The certificate bundle.** An `https://` server signed by a private certificate authority (CA) needs `upstream.tls.ca_file` set to a bundle, mounted in the proxy's container, that includes this CA. Add the new CA and keep the ones already present. The bundle isn't the setting to use when the CA is public or was added to the proxy's image; in those cases set `upstream.tls.include_system_cas` to `true`.

**The address allowlist.** Until you set `upstream.allowed_ips`, the proxy permits the RFC 1918 private ranges. Suppose three servers have private addresses and a fourth lies outside those ranges. A list holding only the fourth server's range drops the other three, because the list takes the place of the default. Write the narrowest range that covers the new address, plus the ranges of the other three.

**The egress list.** This one applies only to the Helm chart with its egress policy on. The new server has to appear in the top-level value `networkPolicy.egress.mcpServers`. While the list is empty, a default rule allows all pods in the release's namespace. The first entry ends that rule, so fill an empty list with all your servers at once.